A startup that sells a recipe-planning app finds one of its Claude API keys pasted into a public code repository. The team rotates the key, then asks how to make the next leak less damaging. All of its Claude traffic leaves from a handful of servers with known addresses.

IP allowlisting on Claude Platform fits this case. It is a beta feature that accepts covered requests, meaning requests to the endpoints and interfaces the feature applies to, only from IP ranges that the organization trusts. An attacker holding a leaked key but calling from an unlisted network has a much harder time using it. That can prevent data leaks, and it lowers the chance that the startup is charged for abusive use. To set it up, an organization admin or owner lists the servers' IP ranges in the organization's settings.